A 10MB ceiling and the PNG, JPEG, or WebP formats apply to an uploaded picture on a Claude profile, with a chosen avatar as the alternative, and that same image serves as the Claude account photo. The 280-character cap belongs to the bio. The 50-character cap and the ban on the @ sign belong to the optional name. Four link slots exist: X, Threads, GitHub, and your website, one apiece. Name, bio, and link edits need a paid plan, and Claude profiles are an Ultra plan beta.